The operations lead at a furniture maker wants staff to see only the company's in-house plugins in Claude, because the long list from outside catalogs distracts new hires. She is an Owner of their Team organization and has been hiding entries one at a time.

On Team and Enterprise plans she can drop a whole catalog source, such as Anthropic's directory or a partner catalog, so members stop seeing its plugins:

1. Open **Marketplaces** in **Organization settings**.
2. Look for the row with **Catalog** under its name. The **Sync** column says **Managed by Anthropic**, or **Managed by** followed by the partner's name for a partner catalog.
3. Open the menu at the row's end and choose **Remove from organization**.
4. In the **Remove source** dialog, select **Remove**.

The source can be added again later through **Browse Anthropic sources**.